Priya maintains a booking tool for a chain of yoga studios. She wants a class schedule to appear inside the chat and keep working after it first draws, so that later results refresh it and clicks reach Claude. She wonders whether the panel is a one-time snapshot.

It is not. The `build-mcp-app` skill, part of the `mcp-server-dev` plugin in anthropics/claude-plugins-official, covers MCP apps: standard MCP servers that also serve interactive widgets, which the chat host renders in an iframe. The widget's script talks to the host through the `App` class from `@modelcontextprotocol/ext-apps`. That link is a persistent bidirectional connection. The widget stays alive as long as the conversation is active, receiving new tool results and sending user actions. Priya's schedule can receive results through `app.ontoolresult` and report a chosen class with `app.sendMessage`.